Rewriting earlier conversation turns is one of two things to look for in Messages API code before replacing `claude-opus-5-5` with `claude-opus-5-6`; meeting the new model's data retention requirement is the other. Both come first in this upgrade. Several other things stay put: what the code specifies for tool choice and thinking carries over, and Claude Opus 5.6 is billed at the same prices as Claude Opus 5.5.